An administrator at an app consultancy is about to require the sandbox for Claude Code through managed settings. The iOS developers object, because they rely on Claude running and testing their app on a simulated iPhone in Claude Desktop and don't want to lose that.

The managed setting `allowMobileSimulatorToolsOutsideSandbox` addresses this case. Set to the JSON boolean `true`, it keeps Claude's iOS Simulator tools on where managed settings require the sandbox.

```json
{
  "allowMobileSimulatorToolsOutsideSandbox": true
}
```

Placement matters: the key must be set wherever the sandbox is required, so the administrator adds it in each place that holds the sandbox requirement. It also needs Claude Desktop v5.1231.0 or later, which means checking the developers' installed versions before the rollout. Managed settings are available to organizations on Team or Enterprise plans.